**Fields of a `skills/list` entry**

A `skills/list` entry in the Model Context Protocol (MCP) Skills extension has three fields:

- `uri` is the resource URI of the skill's `SKILL.md`, such as `skill://code-review/SKILL.md`.
- `frontmatter` holds all YAML frontmatter fields, unchanged, including `name` and `description`.
- `resources` is the complete file manifest, or `"dynamic"` for generated content.

Each entry is complete, so clients do not need to call `skills/get` for additional metadata.